Samir publishes internal tooling for his agency's developers through a plugin marketplace. The Claude Code binary on their self-hosted runners is pinned, and he wants the marketplace to pick up his frequent releases automatically without touching that pin.

One environment variable on the runner covers this. The runner is the process that executes Claude Code cloud sessions on the agency's own Linux or macOS hosts, and `FORCE_AUTOUPDATE_PLUGINS` is among the settings it reads from the environment only:

```bash
export FORCE_AUTOUPDATE_PLUGINS=1
```

At `1`, plugin marketplaces are allowed to auto-update even though the binary is pinned. The variable is unset by default, so Samir has to opt in by adding it to the environment of the runners where he wants the updates. Self-hosted environments are in public beta on Team and Enterprise plans.